**Questions and answers: `Your connected GitHub account can't see <owner>/<repo>` in Claude Code**

*When does this message appear?*
It appears after `/code-review ultra <PR#>` or `claude ultrareview <PR#>`, the commands that start ultrareview, Claude Code's cloud review, on a pull request. The GitHub account connected to your Claude account can't read the pull request's repository, so the cloud clone would fail and Claude Code refuses the launch.

*My account is connected. Why can't it see the repository?*
The message lists the usual causes. The Claude GitHub app may not be installed on the repository's owner, or it may be installed without a grant for this repository. Web-connected accounts need the app for private repos. A different GitHub account from the one you expect may also be the connected one.

*My local `gh` CLI reads the repository without trouble. Can ultrareview use that login?*
Yes. Run `/web-setup` to connect the GitHub CLI login to your Claude account, then rerun the review.

*What if `/web-setup` isn't available in my session?*
Install the Claude GitHub app at https://github.com/apps/claude/installations/new and rerun the review. In a session without `/web-setup`, the app install is the only fix that the message names.

*Did the failed attempt cost anything?*
No. Claude Code doesn't spend a free run or bill usage credits for the refused launch.

*Has Claude Code always tested repository access up front?*
No. Before v2.1.248, it didn't check this before launching a pull request ultrareview.